To keep long script-development sessions alive, a screenwriting app runs its own background job: it watches the transcript length, makes a separate call to condense the early scenes' discussion, and splices the result back into the history. The job breaks often, and the team is tired of maintaining it.

Server-side compaction on the Claude API does this work without the extra machinery. It summarizes the earlier parts of a conversation, it does so automatically, and the summarizing happens on the server, not in the app's code. The effect is that a writer's session can go on past the context window limit, the maximum amount of history and new output that the model holds at once.

Compaction is a beta feature. It works with Claude 4.6 and later models and with Claude Mythos Preview, so the team should confirm its model is in that group before retiring the homemade job.